Even with the `thinking-binding-controls-2026-08-01` beta header in place, a Claude Messages API request carrying the preserved-thinking control `block_binding` can be refused because of its thinking type. A Claude Fable 5.2 request of type `enabled` gets a 400, a Claude Sonnet 5.5 request of type `"between_tools"` cannot include the object, and any model returns a 400 for the object alongside `"disabled"`. For models that check replayed `thinking` blocks against the conversation history, the working type is `adaptive`:

```json
{"thinking": {"type": "adaptive", "block_binding": {"prefix_mismatch_behavior": "drop_block"}}}
```